**Which headers does the Managed Agents Get Agent call accept?**

The reference for the beta Claude API endpoint `GET /v1/agents/{agent_id}` lists three headers, each marked optional:

- `anthropic-version` is a string.
- `anthropic-beta` is an array of `AnthropicBeta` values.
- `anthropic-workspace-id` is a string.

Although they are marked optional, the documented curl calls do send the first two, as `anthropic-version: 2026-10-21` and `anthropic-beta: managed-agents-2026-04-01`. The third appears in the call for Claude Platform on AWS, which passes `anthropic-workspace-id: $ANTHROPIC_AWS_WORKSPACE_ID`. Authentication comes on top of these three; on the Claude API the documented call uses `Authorization: Bearer $ANTHROPIC_API_KEY`.